**Timeline of an internal organization, from unlinked to first request**

Companies that offer Enterprise Frontier Safeguards (EFS, in beta) to customers can also get it for an internal organization, the separate organization their staff use for Claude. The rules change as the organization moves through four phases.

**Before the link.** Keep the internal organization away from the Verification Portal (https://portal.anthropic.com). Opening the portal with it, accepting terms with it, or requesting zero data retention (ZDR) for it can each block the link.

**Step 1: create or link.** In the portal, pick the organization that carries customers' traffic, go to **Programs**, and follow the steps on the **Enterprise Frontier Safeguards** card. The resulting link is permanent.

**Step 2: the waiting period.** This phase applies when the portal says it copies ZDR to an organization you create. While Legacy ZDR is not yet on there, three actions in that organization stop the copy: setting up EFS, setting up a customer-managed key, and turning off Anthropic Human Review. Requests sent during the wait are retained. To see progress, switch to the internal organization in the Claude Console and reload https://platform.claude.com/data-controls/retention. The phase ends when **Policy for new workspaces** reads **Legacy ZDR** where it used to read **Anthropic managed**. If that never happens, ask your Anthropic account team.

**Step 3: set up EFS.** Do this in a new workspace of the internal organization. An organization created through the portal also needs its own credits or a contract, and without one of them it can't send requests.